**`callAgent` and `fetch` in action handlers**

`context.callAgent<T>()` gives action handlers in the Claude Agent SDK email-agent demo their AI capabilities. It requires a `prompt`, optionally takes `systemPrompt`, `tools` and `maxTokens`, and returns `Promise<T>`. `context.fetch()` gives handlers access to external APIs; it takes a URL and optional request options and resolves to a `Response`. Both are members of the TypeScript interface `ActionContext`.

```typescript
callAgent<T = any>(options: {
  prompt: string;
  systemPrompt?: string;
  tools?: string[];
  maxTokens?: number;
}): Promise<T>;

fetch(url: string, options?: RequestInit): Promise<Response>;
```